The same review comment keeps coming back, or Claude repeats a mistake in Claude Code: rather than correcting it once more in chat, edit CLAUDE.md, which Claude sees every session. If instead you adjust a workflow manually each time you run it, revise the skill that defines it. Both maintenance cues come from the same triggers that tell you when to add a Claude Code extension in the first place.